To keep his chat archive small, a solo developer of a novel-drafting tool trims long strings and drops fields that he cannot read. Two fields on a conversation summary block from Claude look like gibberish, and he wonders whether to shorten them before replaying the history.

They should stay as they are. In the Claude beta Messages API, a `compaction` block summarizes previous context and has two optional fields that travel back untouched. `encrypted_content` is opaque metadata from prior compaction, to be round-tripped verbatim. `signature` is the block's signature as returned, also to be sent back verbatim. Each is a string or null.

```json
{
  "type": "compaction",
  "content": "<summary as returned>",
  "encrypted_content": "<exactly as returned>",
  "signature": "<exactly as returned>"
}
```

His archive now stores both values character for character and puts them into the next request unedited.